**`zoom` in practice: typical targets and later coordinates**

`zoom` gets called by Claude models using the `computer_toolset_20260801` computer use toolset, such as Claude Opus 5.5 on the Claude API, when a question concerns something illegible at the screenshot's default resolution. Typical targets are sidebar file names, tab titles, status-bar text, line numbers and button labels. Should the expected zoom not happen, ask about one region or element rather than the entire screen. The close-up image has no effect on positioning: coordinates sent afterward are still expressed in the full screenshot's space and are never relative to the zoomed image.